**Tagging a chat's Claude API calls with a conversation ID in C# tracing**

*A single chat in my app makes several Claude API calls. With OpenTelemetry tracing in the Anthropic C# SDK, how do I label those calls as belonging to the same conversation?*

Set a conversation ID. Call `WithOptions` on your existing `AnthropicClient`, put the ID in `OpenTelemetryRequest.ConversationId`, and make that conversation's calls through the object that `WithOptions` returns:

```csharp
var conversation = client.WithOptions(options => options with
{
    OpenTelemetryRequest = new() { ConversationId = "conv_42" },
});
var message = await conversation.Messages.Create(parameters);
```

In this code, `parameters` is your Messages request and `"conv_42"` is an example ID. The call is made on `conversation`, not on `client`. The option to set is `OpenTelemetryRequest`, which is separate from the `OpenTelemetry` option used for settings such as content mode.